A genealogy service added a "quick answer" button to its research chat on Claude Haiku 5.5. Pressing it makes Claude reply without reasoning, and every press returns a 400 error. Normal messages work, and both paths share one request builder full of options for managing Claude's earlier reasoning.

The shared options are the place to look. Two features conflict with turning off thinking on the Messages API: thinking block clearing, and the `block_binding` field of preserved thinking. A request that has thinking off and uses either one gets a 400 error.

The quick path should leave both out when it sends `thinking={"type": "disabled"}` in Python. With that value, `thinking` takes no other field, and Claude Haiku 5.5 needs `high` effort or lower. If the chat depends on those two features, the button can't turn thinking off, and lower effort is the better first step for speed anyway.